**Q: Why does the due date in my intake's deadline block sometimes show a real date and sometimes a VERIFY placeholder?**

It depends on where the date comes from. In Anthropic's claude-for-legal legal-clinic plugin, the `/legal-clinic:client-intake` skill puts a date in the `due=` field of a `/legal-clinic:deadlines --add` block only when the triggering document states it, such as a hearing date on a summons, an ICE check-in date, or a renewal deadline on a protective order. For a computed date (counting days from a triggering event) or a jurisdictional deadline (a response deadline, statute of limitations, or notice window under a specific rule), it leaves `[VERIFY — student + supervisor compute]`. The deadlines skill does not compute dates, so the student and supervisor do the math and update the entry.